**Comparison: Veeva, the Broad Institute and Benchling on Building AI for Life Sciences**

Three organizations quoted on Anthropic's Claude for Life Science Teams page make software or tools that other people in the field use. Their statements differ in what they name and in what they say they contribute.

| Organization | What it names | What it says it brings | What it says about Claude or Anthropic |
|---|---|---|---|
| Veeva | Veeva AI | Its applications, data and domain expertise | Claude is combined with these assets in Veeva AI |
| Broad Institute | Terra Powered by Manifold | Close work with Manifold on the next generation of Terra.bio | AI agents built on Claude are among the upgrades |
| Benchling | AI for the next chapter of R&D | More than a decade as scientists' source of truth for experimental data | Anthropic is building an ecosystem the right way |

Veeva's statement defines a product. It calls Veeva AI "industry-specific agentic AI," and it treats Anthropic's Claude as one ingredient next to Veeva's own applications, data and expertise in the domain.

The Broad Institute's statement describes a collaboration. Terra Powered by Manifold is the next generation of the Terra.bio platform, and the institute has been working on it closely with Manifold. According to the institute, the Claude-based agents enable scientists to carry out tasks "at an entirely new scale and efficiency."

Benchling's statement makes an argument about the industry. Its position is that "AI in R&D only works through an ecosystem." It credits Anthropic with bringing together the best technologies while putting access, governance and interoperability first.